**What to write for each listed plugin**

Tomasz, a data analyst, is listing his SQL helper for coworkers and isn't sure what to fill in. He is editing the `marketplace.json` file of a Claude Code plugin marketplace, the catalog his coworkers install from. Three fields cover most entries in its `plugins` array:

- `name` is the identifier users type before `@` when they install.
- `source` says where Claude Code fetches the plugin. It is a relative path string for a plugin inside the marketplace directory, or a source object for a plugin outside it.
- `description` is the line users see next to the plugin when they browse the marketplace in `/plugin`.

```json
{
  "name": "sql-helper",
  "source": "./plugins/sql-helper",
  "description": "Helpers for writing warehouse queries"
}
```

Of these, `name` and `source` are required in every entry. If the marketplace is named `analytics`, coworkers run `claude plugin install sql-helper@analytics`.